**Q: Our planning phase keeps shrinking and nobody writes long design docs anymore. What does Anthropic suggest for security at that stage?**

The principle that Anthropic Deputy CISO Jason Clinton gives for the Plan stage of an AI-native software development lifecycle is "Connect security agents to organizational context." In his July 21, 2026 article, he argues that as the planning cycle compresses, it is much more effective to bring security agents to where the context already lives, such as chat threads, prior reviews and the codebase. The alternative, forcing detailed documentation at stages that may no longer require it, works less well in his view. Whichever route a team takes, Clinton says, agents need context outside of the code itself.